Storing a PNG once, so that several Claude Messages API calls can use it, is a job for the Claude Files API. From Python, describe the picture with three values in order: what it is called, the file opened for binary reading, and its content type.

```python
image_file = client.files.upload(file=("photo.png", open("photo.png", "rb"), "image/png"))
print(image_file.id)
```

The upload itself is free, and content later used in messages is billed as input tokens. No beta header is sent, which requires Anthropic Python SDK 0.124.0 or later. The tuple goes into the `file` argument of `client.files.upload`.